One version of Claude Code may write a plugin install record whose fields another version fails to parse, even though the JSON is valid and the plugin id is valid too. A different writer, possibly a newer release, is the likeliest explanation for such a record. The version that can't parse it does not rewrite the file while the record remains, which keeps the record intact. Claude Code reports this situation as `installed_plugins.json holds a record under "<id>" that this version of Claude Code cannot read`.